Messaging between projects, the Claude feature that lets one project message a user's other projects, was announced on December 22, 2026 as a beta. It is offered in the Claude apps on three plans: Pro, Max, and Ultra. The changelog lists the account type as Individual. Anthropic notes that the feature may change during the beta.